**What counts as an update to a Claude Academy enrollment**

Three kinds of event set the update time of a Claude Academy enrollment. The first is Claude Academy recording the enrollment. The second is a change to the member's progress in `status` or to the badge timestamp in `badge_issued_at`. The third is the member moving the enrollment to this organization. The latest of them, as an RFC 3339 timestamp, is the `updated_at` field. Claude Enterprise organizations without HIPAA readiness read it from the Claude API's List Academy Enrollments endpoint with an Admin API key scoped `read:academy`.